# Incident write-up: a revoked CA on an MCP tunnel

This fictional review covers a Claude Enterprise MCP tunnel installed with Helm under the name `mcp-tunnel`. The procedures apply to a research preview tunnel only on release 3.0.0 or later.

**What we saw.** Tool calls stopped working, and the proxy, which forwards tunnel requests to our MCP servers, logged `tls handshake failed` for each one. We first dismissed the message because we had seen it before. A lone line during a reconnect is expected. Repetition on every request is different: it shows that Anthropic is rejecting the proxy's certificate.

**Diagnosis.** We printed the fingerprint of the certificate authority (CA) that the install uses. An Owner opened the tunnel's page from **Organization settings > Tunnels** in claude.ai and compared it with **Certificates**. The CA was not active there, because it had been revoked.

**Fix.** A revoked CA, like an expired one, calls for replacing the tunnel's CA, and we did that. Had it been our own CA that nobody ever added, an Owner adding it to the tunnel would have been the remedy.

**Escalation kit.** In case the fix failed, we prepared what the Anthropic account team needs: the tunnel ID and domain, the failure time, the log lines, and output from the tunnel client's `doctor` command:

```bash
kubectl -n mcp-tunnel exec <pod> -c tunnel-client -- \
  /tunnel-client doctor --config /etc/tunnel-client/config/tunnel-client-config.yaml
```

We read through the log lines before attaching them, since tunnel logs can contain sensitive data.